Result formatting is a place to look when a Claude API application no longer gets several tool calls in one response, because such calls continue to work only while results obey the formatting rules. A developer with the opposite goal has an option too, since the behavior can be turned off. The rules and the means of disabling both fall under Parallel Tool Use.